**Q: My understanding is that the Clinical Trial Forecast integrator has to carry over trial statistics exactly instead of paraphrasing them. Correct?**

Yes. The integrator prompt of the Clinical Trial Forecast skill, in Anthropic's GitHub repository anthropics/life-sciences, guides the agent that writes the synthesis for one report section. When it asks for the numbers that support the current beliefs, it adds the instruction "keep n/N, means, SDs, CIs exactly". That covers four kinds of statistic: n/N counts, means, standard deviations (SDs) and confidence intervals (CIs). The same prompt also says plainly, "Do not invent facts." An agent following it keeps the supporting figures in the synthesis as they were given and does not make up material to fill a gap.